What happens if two mounted GitHub repositories each contain a `release-process` skill? In Claude Managed Agents (beta), the agent can use both, because each is given to it with its own path. The outcome is identical when the matching name belongs to a skill attached to the agent. Repository skills, found in a repository's root `.claude/skills` directory, operate side by side with those listed in the agent's `skills` array.